Consider a Claude Sonnet 5 pipeline that forces tool use in its requests. Pointed at Claude Sonnet 5.5 as launched on September 28, 2026, those requests came back with a 400 error. When reviewing such code ahead of a migration, look at the `tool_choice` parameter: the two types that Claude Sonnet 5.5 rejected were `any` and `tool`.